The remote MCP server connection procedure for the Claude API has three steps, taken in this order:

1. Review the documentation for the specific server.
2. Make sure the necessary authentication credentials are in hand.
3. Follow the server-specific connection instructions from the company that provides it.

A remote MCP server is a company-deployed server offering remote access to services and tools through the MCP protocol, and developers reach it with the Anthropic MCP connector API. Before connecting, users should review its security practices and terms and be sure they trust it.